**Did the plugin help overall? Reading the top of an eval report**

To judge a Claude Code plugin's effect on an entire test suite, start at the top of the `claude plugin eval` HTML report. Averaging each case's with-plugin score gives the tile labelled Suite score. Its distance above or below the no-plugin baseline score appears as Ablation Δ. The number of cases reaching the threshold shows under Cases, and the fraction of with-plugin runs that passed all their graders (the pass/fail checks) shows under Perfect runs. A verdict line accompanies these tiles.